Task budgets and Priority Tier commitments attached to the executor model stop at the executor when a request uses the Claude API's beta advisor tool. The executor is the model that carries out the task, and the advisor is the higher-intelligence model it consults. Tokens used by the advisor do not draw from a task budget applied to the executor. Priority Tier applies to each model independently, so advisor calls run at Priority Tier only when the organization also holds a commitment on the advisor model itself.